**Quick start or full setup? A decision guide for the regulatory-legal plugin**

The `cold-start-interview` skill in the regulatory-legal plugin (anthropics/claude-for-legal) runs one of two paths, according to what the user chose beforehand.

**Choose quick start if defaults will do for now.** Claude asks only about watchlist scope and Part 0, the part that covers role, practice setting and integrations. The rest of the configuration is written with `[DEFAULT]` markers, so the materiality threshold, digest cadence and policy library structure begin as defaults.

**Choose full setup to answer everything at once.** This path runs the whole interview flow.

**Changing course later is possible.** The closing message of a quick start says that an output that feels off is usually a default that should be tuned, and that the skill producing it will say which one. Two commands are offered, the first for doing the whole interview at any time and the second for redoing a single part:

```
/regulatory-legal:cold-start-interview --full
/regulatory-legal:cold-start-interview --redo <section>
```

**The role question comes up on either path.** Its answer reaches every skill in the plugin through the work-product header and the framing of outputs. A lawyer sees "ATTORNEY WORK PRODUCT." A non-lawyer receives research framing, along with attorney-review checkpoints ahead of regulator-facing steps.

**A paid feed is not a precondition for either path.** The skill states that the core features need only free feeds and file access. The Federal Register API is free, public and always available without an MCP connector, and together with manual paste it handles US federal coverage. Paid feeds contribute enrichment and alert import.